Four Zoom IQ team APIs separate the two classic OAuth read scopes for teams: Get Team Detail, List Team Managers, List Team Members and List Unassigned Team Users. The Zoom plugin's `classic-scopes.md` file in anthropics/knowledge-work-plugins places them under the scope described as "Get team info", which is `iq_team:read:admin`. List Account Teams, current and deprecated, appears there as well, and it is the only API under the "Get team info in User level" scope, `iq_team:read`.